**Code review: a hard-coded allowlist that blocks valid Claude trace destinations**

This pull request adds a Python check to an internal tool that approves where OpenTelemetry traces from the Claude API and the Anthropic SDK may be sent. A trace records one request through a system, and it consists of spans, such as a model request or a tool use.

```python
PARTNERS = {
    "Amazon CloudWatch Omni", "Arize AI", "Braintrust", "Databricks",
    "Datadog", "Dynatrace", "Elastic", "Grafana Cloud", "Honeycomb",
    "Langfuse", "LangSmith", "Mixpanel", "New Relic", "PostHog",
    "Pydantic Logfire", "Raindrop", "Sentry", "Snowflake", "Splunk",
}

def can_receive_claude_traces(platform_name):
    return platform_name in PARTNERS
```

**Comment 1, on the set.** The contents are correct. I counted 19 entries, and they match the partner platforms that Anthropic names for Claude OpenTelemetry traces.

**Comment 2, on the function (blocking).** The function name promises one thing and the body tests another. Whether a tool can take traces of Messages API requests, tool uses and Claude Managed Agents sessions is decided by its support for the OpenTelemetry Protocol (OTLP). Partner status is not the requirement. As written, the check would reject a backend that accepts OTLP simply because its name is missing from `PARTNERS`.

**Comment 3, suggested fix.** Record protocol support for each platform in our own inventory and test that field. Keep the partner set as a label only.

```python
def can_receive_claude_traces(platform):
    return platform["accepts_otlp"]

def is_named_partner(platform):
    return platform["name"] in PARTNERS
```

**Comment 4, on tests.** Please add two cases. A named partner such as Braintrust should pass both functions. An unlisted platform with `accepts_otlp` set to `True` should pass the first and fail the second. That pair captures the relationship: the 19 partners belong to the group of OTLP destinations, and the group is open to any other platform that speaks the protocol.